Take an application on the Claude API that performs 2,000 successful searches and 2,000 page retrievals in a month. The searches add $20 USD in usage fees on top of tokens, since the web search tool costs $10 USD per 1,000 searches. The retrievals add $0 in usage fees. They are handled by the web fetch tool, whose only cost is the standard token charge for whatever fetched content enters the conversation context.